**How to get the ElevenLabs and Claude voice assistant running**

These steps set up the ElevenLabs <> Claude cookbook from Anthropic's `anthropics/claude-cookbooks` repository and start its WebSocket voice assistant.

1. Move to the cookbook's directory, then create and activate a Python virtual environment.

```bash
cd /path/to/claude-cookbooks/third_party/ElevenLabs
python -m venv venv
source venv/bin/activate  # On macOS/Linux
# OR
venv\Scripts\activate     # On Windows
```

2. Obtain two API keys. The ElevenLabs key comes from elevenlabs.io/app/developers/api-keys, and the Anthropic key comes from console.anthropic.com/settings/keys. When you create the ElevenLabs key, give it at least four permissions: text to speech, speech to text, read access on voices, and read access on models.

3. Copy the example configuration file.

```bash
cp .env.example .env
```

Open `.env` and add both keys.

```
ELEVENLABS_API_KEY=your_elevenlabs_api_key_here
ANTHROPIC_API_KEY=sk-ant-api03-...
```

4. With the virtual environment still activated, install the dependencies.

```bash
pip install -r requirements.txt
```

5. The cookbook recommends working through its Low Latency Voice Assistant Notebook at this point. Once you understand its concepts, launch the script.

```bash
python stream_voice_assistant_websocket.py
```

The Enter key controls each turn of the conversation. Press it once to start recording, speak your question into the microphone, and press it again to stop recording. The assistant then answers in natural speech. You can repeat the cycle for another question, or press Ctrl+C to exit the program.